**I'm new to Vaadin, so forgive the basic question. I assumed the Vaadin plugin for Claude was just a documentation search. Is that all it does?**

No, documentation lookup is only one part of it. The Vaadin plugin's entry in the Claude marketplace also lists skills for specific pieces of application work. Five of them cover project setup, Aura theming, visual design, form layouts and browserless UI tests. For a newcomer, that means the plugin addresses starting a project, styling and designing it, laying out forms, and testing the user interface without a browser. A further skill reviews code for workarounds where Vaadin already has an API.